Priya runs platform operations at a logistics firm. Her team keeps a spreadsheet of which Claude workspaces belong to each monitoring destination, and the spreadsheet has drifted out of date. She wants to read the real list from Anthropic.

The Claude API has an endpoint for this in the beta organization part of its reference: List Telemetry Destination Workspaces. A telemetry destination can carry its own workspace list, and this call returns the workspaces on that list, with the newest entry first:

```
GET /v1/organizations/telemetry_destinations/{destination_id}/workspaces
```

Priya puts her destination's `tdst_...` ID in place of `{destination_id}` and reads the entries from the top, where the most recent additions appear. Archived workspaces are part of the result. If the destination's `workspaces.type` is `all`, it has no list and the page comes back empty.